**Q: Why does the report-builder skill insist on fetching everything at once, and what happens when one system fails?**

That is the parallel-pull rule in Anthropic's Small Business plugin: every call to a connected system goes out in one batch. The skill's reasoning is that reports commonly touch four or five systems, and pulling from them one after another turns a thirty-second skill into a two-minute wait that owners will not sit through twice.

For failures, the skill tells Claude to record them internally and surface them in the report appendix. They are never raised mid-stream.